**After my plan gets auto-approved I'd like Claude Code to land in `acceptEdits`, not whatever mode I was in earlier. Possible without changing my saved settings?**

Yes. Have your `PermissionRequest` hook return a `setMode` entry in the `updatedPermissions` array of its decision. Setting `destination: "session"` on that entry applies the mode without writing it to a settings file. This hook, matched on `ExitPlanMode`, switches a terminal session to `acceptEdits`:

```json
{
  "hooks": {
    "PermissionRequest": [
      {
        "matcher": "ExitPlanMode",
        "hooks": [
          {
            "type": "command",
            "command": "jq -c '{hookSpecificOutput: {hookEventName: \"PermissionRequest\", decision: {behavior: \"allow\", updatedInput: .tool_input, updatedPermissions: [{type: \"setMode\", mode: \"acceptEdits\", destination: \"session\"}]}}}'"
          }
        ]
      }
    ]
  }
}
```

Without `setMode`, Claude Code restores the mode active before plan mode.